**One place to see every settings error on a self-hosted Managed Agents server**

To see all kinds of settings errors on a self-hosted Claude Managed Agents server, whether they concern mail, `console.url`, or the settings file itself, search the server log, and do so before restarting the server. On Kubernetes, this command prints it:

```
kubectl -n cma-server logs -l anthropic.com/role=server --tail=-1 --prefix
```

For the mail errors alone there's a second option, the `check-mail` command, which also displays those messages.